Guest accounts on a stargazing app have no name, email, or country attached. Users open the app and ask its Claude-powered guide what is overhead. The developer worries that Anthropic can't separate one guest's requests from another's unless the app starts collecting personal data.

It can. A user profile on Claude Platform lets Anthropic distinguish one end customer's requests from the rest, and neither creating nor using one requires identifying information about that customer. Every field is optional, including a name or metadata. The smallest valid body for `POST /v1/user_profiles` is an empty JSON object:

```json
{}
```

The response is the new user profile with its `uprof_` ID. The developer makes this call once for each guest account and then sends the ID on every Claude API request for that guest, leaving the signup flow unchanged.